**Which Claude models take the `eu` prefix**

`eu` is a prefix for Amazon Bedrock inference profile IDs, as in `eu.anthropic.claude-opus-5-5`. Anthropic's table lists it for 14 of 20 Claude models on `bedrock-runtime`, among them Claude Fable 5.2, Mythos 5.2 (limited availability), Opus 5.5, Sonnet 5.5 and the deprecated Opus 4.5. It is absent for Claude Opus 5.6, Sonnet 5.6, Fable 5.1, Fable 5, Mythos 5.1 and the deprecated Opus 4.1. AWS's Anthropic model cards can differ, since AWS adds prefixes over time.